When a test question hands over the exact title of the item being sought, an LLM can locate it by simple keyword search and read off the answer. Asking who created the pull request titled "Add authentication feature" is such a case: solving it takes no deep exploration, no real understanding, and no synthesis or analysis. A question like that is too easy for evaluating an MCP server, the kind of server that provides tools to an LLM. The MCP Server Evaluation Guide in Anthropic's mcp-builder skill lists it among its poor questions under the label "Too easy with keyword search".